`/pre-meeting`, a skill in Anthropic's Claude for Financial Advisors plugin that prepares client review documents, treats the portfolio it saves in the portfolio analytics platform as the ground truth that the prep's figures were computed against. The skill describes that platform (for example BlackRock Advisor Center) as not a system of record, with portfolios that are point-in-time artifacts by design. On that reasoning, one saved portfolio piling up for each prep is intended behaviour, and the skill says it is "not mess to clean up."